**Q: What did Figma's CEO think of Claude Sonnet 4.5?**

Dylan Field, Figma's CEO, called Sonnet 4.5 "a very impressive model" in Anthropic's Figma case study, citing how much it can plan ahead and how much it can reason about complex codebases. He highlighted the improved round-trip workflow between Figma Design and Figma Make. That round trip means copying designs in, generating working prototypes, and then bringing them into the design canvas to iterate further and compare explorations side by side. Field said Figma had no idea how much better the round trip would get with Sonnet 4.5, and he called it "a very happy surprise."